An engineer at a furniture retailer is rolling out Claude Enterprise to store planners, who upload floor plans from their phones and continue the conversation on laptops. She wants to know whether the company's own encryption key reaches all of those places or only the browser.

A customer-managed encryption key (CMEK) on Claude Enterprise encrypts chat content, skills and plugins included, along with chat attachments and project attachments. Skills supplied by connectors have two exceptions, cached skill lists and saved skill approvals, which stay under Anthropic's key. Chats in the unified Claude experience, which combines chat and Cowork, are covered on the web, in Claude Desktop and in the mobile apps. A floor plan attached to a chat or project is therefore under the retailer's key. Backups and snapshots inherit that key as well.